**Q: What ethics groundwork does the legal-clinic plugin expect before students touch a real case with it?**

Four preconditions, set out in Part 0 of the `cold-start-interview` skill in Anthropic's `legal-clinic` plugin (anthropics/claude-for-legal). They are to be confirmed with the clinic's supervising attorney and the school's IT or ethics office before the professor interview starts and before any student uses the plugin on a real client matter. The skill says not to skip this step.

1. The Claude account tier and its data-handling terms.
2. Client consent and disclosure practices for AI-assisted work.
3. How privileged and confidential material is handled.
4. Heightened-confidentiality considerations for particular practice areas.

Claude is instructed to capture the professor's answers and to flag in the plugin config any precondition that remains unresolved.